Seven tools make up one Claude Marketplace plugin for working with meeting history. Two carry meetings in their names: `search_meetings` and `list_upcoming_meetings`. The other five are `list_action_items`, `list_activities`, `get_multiple_documents`, `get_user_preferences` and `date_time`. Together these are the tools of Krisp, the plugin that brings meeting transcripts and notes into Claude as context.